**Q: I've worked with plenty of REST APIs, so I assume changing a member's role in Anthropic's organization API is a PATCH or PUT on the user resource. Correct?**

The resource is right, but the method is not. In Anthropic's organization API, the Update User endpoint is called with POST:

```
POST /v1/organizations/users/{user_id}
```

Update User updates a member's organization role, and `{user_id}` identifies the member whose role you are changing. That path is shared with Get User, which uses GET to retrieve the member, and with Remove User, which uses DELETE to remove the member. Among the Users endpoints, POST is the method documented for role changes.